Blast Radius, a Claude Code mod that previews what a risky shell command would change, was built with Claude in Claude Code. It began as one of ten ideas for mods that Claude wrote, and a build prompt then picked it and two other ideas by number. Claude Sonnet 5 was the model used for the test runs and the screenshots. The mod itself doesn't call a model.